**`stop_reason.event_ids` on `session.status_idle` (Amazon Bedrock)**

`stop_reason.event_ids` is a field of the `session.status_idle` event in Managed Agents sessions on Amazon Bedrock (beta). It can list the id of a tool use event that is waiting for a `user.tool_confirmation` or a `user.custom_tool_result`. It is only an additional place where the id may appear, because the idle event can come much later than the tool use event, or never come at all.